**Get Deployment Run with curl on the Claude API**

Get Deployment Run, a beta Managed Agents endpoint, returns the record of a single deployment execution. On the Claude API the host is `api.anthropic.com`, and the API key travels as a bearer token in the `Authorization` header. The shell variable `DEPLOYMENT_RUN_ID` holds the run's identifier.

```bash
curl https://api.anthropic.com/v1/deployment_runs/$DEPLOYMENT_RUN_ID \
    -H 'anthropic-version: 2026-10-21' \
    -H 'anthropic-beta: managed-agents-2026-04-01' \
    -H "Authorization: Bearer $ANTHROPIC_API_KEY"
```